Looking at a marked-up page of a flat permit application, Fatima, an office manager at a landscaping firm, notices that one red outline overlaps the word "Date" instead of the blank line above it.

For that situation, the PDF skill's FORMS.md in the research-agent demo of `anthropics/claude-agent-sdk-demos` gives Claude a loop to follow. Validation images are page images with red rectangles on entry areas and blue ones on labels, generated from `fields.json`. If any rectangle looks wrong, Claude is told to fix `fields.json`, regenerate the validation images and verify again, repeating until the bounding boxes are fully accurate. Regenerating uses the same per-page command, run from the directory containing FORMS.md:

```
python scripts/create_validation_image.py <page_number> <path_to_fields.json> <input_image_path> <output_image_path>
```

In Fatima's case, the date field's `entry_bounding_box` moves onto the area above the line, and the new image is inspected again.